**How fast an MCP webhook endpoint should answer**

About 5 seconds is a common amount of time for an MCP server to wait on a webhook response, but each server picks its own value and the protocol defines none. An endpoint that does its heavy work before replying risks missing that limit. The recommended order in the MCP Events Extension (SEP-3415, created 2026-10-05) is to accept the event durably, by saving it or putting it on a queue, reply with `2xx`, and do the rest asynchronously. An attempt that takes too long is treated as failed with `lastError: "timeout"` and retried.